**Reading an organization's rate limits: the shape of the response**

The Rate Limits API, part of Claude Platform's Admin API, reports organization-level limits through `/v1/organizations/rate_limits`. These limits cover the Messages API and its supporting resources. In the Python SDK, the default client reads an Admin API key from `ANTHROPIC_API_KEY`, and one call lists everything:

```python
import anthropic

client = anthropic.Anthropic()

for entry in client.organization.rate_limits.list():
    models = f" ({', '.join(entry.models)})" if entry.models else ""
    print(f"{entry.group.type}{models}")
    for limit in entry.limits:
        print(f"  {limit.type}: {limit.value}")
```

The loop requests further pages by itself, so the code never handles pagination.

At the JSON level, the response has two top-level fields: a `data` array and `next_page`, which is `null` in Anthropic's example response. Every element of `data` describes one rate limit group, meaning a set of limits shared by several models or applied to a resource such as Message Batches. An element carries an `id` (sample values start with `rlt_`), `"type": "rate_limit"`, a `group` object, `models`, and `limits`, which is a list of `{type, value}` pairs.

The `if entry.models` guard exists because not every group is about models. The sample batch entry shows why:

```json
{
  "id": "rlt_01EyY8kq14eviKJPgepbgBH4",
  "type": "rate_limit",
  "group": { "type": "batch", "id": "rlg_01Wn3pBz6kCg9vHtQ7mLxD5a" },
  "models": null,
  "limits": [{ "type": "enqueued_batch_requests", "value": 500000 }]
}
```

Here `models` is `null`, the group has no `display_name`, and the limiter counts enqueued batch requests.

Model groups do fill in `models`. The sample group labeled "Claude Opus 4.x" lists `claude-opus-4-5`, `claude-opus-4-5-20251101`, `claude-opus-4-6`, `claude-opus-4-7` and `claude-opus-4-8`. All five strings count against one set of `requests_per_minute`, `input_tokens_per_minute` and `output_tokens_per_minute` limits.